At a used-car dealership, the trade-in appraisal page should have its agent ready as soon as a salesperson opens the form, yet nothing should run until the vehicle details are submitted. The two-step session lifecycle in Claude Managed Agents (beta) matches that timing. A session is an agent instance within an environment. Step one creates it, shown here in Python with an existing agent and environment:

```python
session = client.beta.sessions.create(
    agent=agent.id,
    environment_id=environment.id,
)
```

This call passes no `initial_events`, so it starts no work. Step two, sending a user event to the session, is what sets the agent going. The developer therefore creates the session when the form opens and sends the user event on submit. A product that wants both steps in a single call supplies events through `initial_events` at creation instead.